A service account on Claude Platform on AWS cannot enumerate workspaces if its IAM policy allows `aws-external-anthropic:*` only on one workspace ARN. That resource constraint silently drops account-scoped actions, among them `CreateWorkspace`, the encryption key actions, and the account-scoped telemetry destination actions. Enumeration is dropped the same way, and the fix is a second `Allow` on all resources for `ListWorkspaces`:

```json
{
  "Effect": "Allow",
  "Action": "aws-external-anthropic:ListWorkspaces",
  "Resource": "*"
}
```